**I was planning to put my company's own hostname, something like app.example.com, in `_meta.ui.domain` for our MCP App in Claude. That's what the field is for, right?**

It isn't a hostname you get to choose. Claude accepts one value only, derived from your connector URL:

```
{hash}.claudemcpcontent.com
```

To get `{hash}`, take the SHA-256 digest of the full connector URL in hexadecimal and keep its first 32 characters. Claude validates the field against the connector URL, so your own hostname would fail, and on the web or in Claude Desktop an error would appear instead of the app. The field is unavailable for local stdio connectors, since they have no URL to hash.